An accounting manager has several questions about last month's figures and would like to type them the way she would ask a colleague. She also has an audit to support and a written analysis of the numbers to prepare. In Campfire's accounting platform, the feature meant for this work is Ember AI.

Ember AI is Campfire's chat interface, powered by Claude. Anthropic's case study of Campfire lists three things that it enables. The first is natural language queries of financial data, meaning the manager asks in everyday words. The second is audit support. The third is flux analyses with detailed commentary, so the analysis arrives with written explanation alongside it. Campfire is an accounting software provider for high-growth tech companies, and Ember AI is one of the key capabilities for which it integrated Claude.